**The site was blocked, but a cached copy got through**

Barring `example.com` from an agent's web tools in Claude Managed Agents (beta) also bars its subdomains, yet an archived or mirrored copy on some other domain is unaffected. Related domains nobody thought to list pass as well. A boundary meant for security names the trusted hosts, and `allowed_domains` is the setting for that. The list of hosts to refuse, which has this gap, is `blocked_domains`.